An operations analyst at a game studio, Dmitri, is building an inventory of the studio's Claude workspaces from Terraform. Before designing the columns, he wants a complete list of what a lookup will hand back.

The `anthropic_beta_workspace` data source in the Anthropic Terraform provider (public beta) exposes eleven read-only attributes: `archived_at`, `compartment_id`, `created_at`, `data_residency`, `display_color`, `external_key_id`, `id`, `inference_data_privacy`, `name`, `tags` and `user_profile_id`. Dmitri reads them and does not set them; the only inputs are the required `workspace_id` and the optional `betas`.

Two of the attributes, `data_residency` and `inference_data_privacy`, contain nested attributes rather than a single string, and `tags` is a map of strings. One column needs extra setup: Terraform reads `inference_data_privacy` only if `efs-2026-10-01` is in `betas`.